When a `web_fetch` URL source tool filter in the Claude Managed Agents beta API has the type "only" or "except", its list needs a way to point at individual tools. Each tool is identified by a small two-field object: a string `name` giving the tool's name, and a `type` whose only permitted value is "tool_reference".

```json
{
  "type": "tool_reference",
  "name": "web_fetch"
}
```

The API reference calls this object `BetaManagedAgentsWebFetchURLSourceToolReference`, and one such object stands for exactly one tool.